Tenants of an apartment complex report leaks and broken lights through a PHP maintenance app, and the manager gets a Claude-written digest. The developer wants "the digest step" to appear by name in traces, with the Claude work beneath it, and so far only prints start and end markers to a log.

An application span does this. A span is a named, timed operation in OpenTelemetry. Opening one around an Anthropic PHP SDK call takes an import and three statements:

```php
use OpenTelemetry\API\Globals;

$tracer = Globals::tracerProvider()->getTracer('my-service');
$span = $tracer->spanBuilder('summarize_issues')->startSpan();
$scope = $span->activate();
```

`getTracer` fetches a tracer from the global provider, `startSpan` begins the span, and `activate` makes it the active one. Activation comes before the SDK call, so that the application's span contains the SDK span. Afterwards, a `finally` block runs `$scope->detach()` and then `$span->end()`.